**Q: A coworker told me PDF uploads only exist in the Claude.ai app, so my script can't do it. True?**

Your coworker is right that Claude.ai lets users upload PDFs, but a developer can reproduce that through the Claude API. You pass the PDF to the model inside a message, using a PDF document block: a content item of type `document` that holds the file as base64-encoded data. In Python, with `base64_string` holding the encoded PDF and `prompt` holding your question, the message looks like this:

```python
messages = [
    {
        "role": "user",
        "content": [
            {"type": "document", "source": {"type": "base64", "media_type": "application/pdf", "data": base64_string}},
            {"type": "text", "text": prompt}
        ]
    }
]
```

Send that list through `client.messages.create` in the Anthropic Python SDK to have Claude work with the document.